**Q: Can I wildcard the server name in a Claude Code allow rule, to approve the same MCP tool across all my servers?**

No. An MCP rule in `permissions.allow` begins with the prefix `mcp__<server>__`, followed by the tool name, and `*` is permitted only in that tool-name part. It can't appear in the server name, so each rule has to spell out its server.

For example, this rule names the `github` server and uses the wildcard for tool names that start with `get_`:

```json
{
  "permissions": {
    "allow": ["mcp__github__get_*"]
  }
}
```

To approve similar tools on several MCP servers without prompts, add a separate entry for each server to the array.